**Lint rules for a Messages API codebase that targets Claude Opus 5.6**

Each rule flags a pattern that can produce a 400 error on Claude Opus 5.6. Rules 1 to 4 guard the prefix check, which requires the `system` prompt, `tools`, and messages before a resent thinking block to be unchanged.

**Rule 1: `system` reassigned inside a conversation loop.** Fix: append a `role: "system"` message carrying the new instructions. It keeps prompt cache hits and works only on a supported platform. Code still running on Claude Opus 4.7, 4.6, 4.5, 4.1, or Claude Sonnet 5 can't use it until it switches.

**Rule 2: `tools` mutated after the first turn.** Fix (beta): add or remove tools in a system message and send your platform's beta header. Cache hits survive this pattern too.

**Rule 3: MCP connector without a pinned tool list.** A change to the server's tools can fail the check. Fix (beta): pin the list.

**Rule 4: `thinking` blocks filtered or moved before resending.** Fix: return all of them in their original positions, counting empty blocks and progress updates, which hold text between tool calls.

**Rule 5: `tool_choice` of type `any` or `tool`** (`toolChoice` in Java and PHP, `ToolChoice` in C# and Go). The error, also raised by the token counting endpoint, is `tool_choice: type "tool" and "any" are not supported for this model.` Forcing code from Claude Opus 5, 4.8, 4.7, 4.6, 4.5, 4.1, or Claude Sonnet 5 triggers this rule. Fix: choose `auto` with strict tool use or structured outputs, say in the prompt when the tool applies, and handle replies that contain no `tool_use` block.